**Briefing: the money and messaging rules of tinyshop**

*Subject.* tinyshop is sample data, a made-up small shop service covering a catalog, stock, orders, coupons, payments, shipping, emails and reports. It is found in Anthropic's claude-cookbooks GitHub repository at `managed_agents/example_data/pr_review/tinyshop`. The requirements for its code are set down as 35 numbered rules in `RULES.md`, whose title is "Rules the code must keep".

*Layout.* Nine headings divide the rules. In file order they cover who may do what, orders, money, stock, shipping, messages, reports and files, the API, and the web page. This briefing deals with two of them.

*Money, rules 7 to 13.* The shop counts in whole cents and rounds a fraction of a cent half up. Discounts come off before tax: tax is charged a single time, on the discounted goods. The total refunded on an order can never exceed the amount captured for it. Coupons carry two limits. Each customer gets at most one use of a coupon, regardless of whether the code is written in upper or lower case, and an expired coupon is refused.

*Messages, rules 21 to 23.* An opt-out is complete, since a customer who opted out gets "no email of any kind". A digest is sent only if something is pending. Event delivery has two guarantees: a handler that fails never stops the remaining handlers, and each handler subscribed at the time an event is published receives that event exactly once.